**Q: I thought tools called from Claude's code had to run strictly one at a time. Can programmatic tool calling do them in parallel?**

It can. In programmatic tool calling on the Claude API, any tool that allows a code execution caller (for example with `"allowed_callers": ["code_execution_20260120"]`) appears in Claude's code as an async Python function. The code awaits these functions with top-level `await`, and it can run several together using `asyncio.gather`. For a tool named `query_database`, the Python in the container could look like this:

```python
results = await asyncio.gather(
    query_database({"sql": "<sql>"}),
    query_database({"sql": "<sql>"}),
)
```

Claude writes this code, not you. Serial calls and loops are also available. The feature requires code execution tool version `code_execution_20260120` or later.